`error.details.error_code` is the response body field that holds the method-specific error code when a call to the Claude API's List Effective Spend Limits endpoint fails. That endpoint, `GET /v1/organizations/spend_limits/effective`, is a beta organization method that reports each member's effective spend limit and period-to-date spend, and it supports Claude Enterprise organizations only. Its one specific code, `organization_type_not_supported`, appears as the value of `error.details.error_code` and comes with HTTP status 400. The general HTTP errors that any Claude API method can return are also possible.